**`--enable-agent-sandbox` and the two checks that go with it**

Passing `--enable-agent-sandbox` to `gcloud` switches on GKE's Agent Sandbox add-on, which self-hosted Claude Managed Agents needs for its sandbox pods:

```bash
gcloud beta container clusters update <cluster> --enable-agent-sandbox
```

If the add-on was on already, check whether a migration is needed. A cluster with zero sandboxes needs this check too. Also look at your Helm version: on GKE 1.36.3-gke.1767000 or later, Helm 4.0.0 through 4.1.0 install the sandbox chart, but the chart can refuse a `helm upgrade` afterward, so avoid them.